Taking over the message history means that your code, not the Claude SDK's beta tool runner, manages the conversation messages. It is the first step in changing Claude's instructions mid-loop. The second step is to append a system message after the turn's tool results. This technique needs a model that supports mid-conversation system messages and tool changes. Leave the system prompt that the runner already sent as it is, since editing sent content can fail.